**Generic fetch error on `https://localhost` in the MCP Inspector**

A generic fetch error while connecting to a server such as `https://localhost` can mean the server uses a self-signed or privately issued certificate. Marking that certificate as trusted in the browser changes nothing, even when working in the web UI. The reason is that all MCP Inspector clients make their connections from Node, and for the web client it is the backend process, not the browser, that connects. Node's own variables, such as `NODE_EXTRA_CA_CERTS`, are what solve the problem.